During a tabletop drill, the team behind a wedding-planning assistant on Claude Platform asks what would be left if they revoked their encryption key tomorrow. Someone writes "nothing readable anywhere" on the whiteboard, and a developer wants to check that claim.

The whiteboard misses at least one category. With customer-managed encryption keys (CMEK), safety screening metadata is retained under Anthropic-managed encryption rather than under the customer's key, and it remains readable after the key is revoked.

This metadata consists of records derived from Anthropic's automated safety scans, such as pattern identifiers and match indicators. It is not conversation content, so it doesn't hold the text of the couples' messages or the assistant's replies. The drill notes should record that revoking the key leaves safety screening metadata readable, and should describe that metadata as scan-derived records.